To repeat a failed or timed-out review from Claude Code's Code Review without writing a comment, check first where the pull request comes from. If it comes from a fork, this route isn't available, and a top-level `@claude review` comment is the way to retry. If it doesn't, open the pull request's **Checks** tab in GitHub, find the **Claude Code Review** check, and click **Re-run**. Skip this step when the check run's summary already reports an automatically queued new review, and wait for that one.